**Q: I'm on call, I can see our logs, but I can't log in to claude.ai or the Claude Console. How can I tell what permissions our Compliance API key actually has?**

If the failing call is a 403 scope error, the logged message tells you. It looks like this:

```text
Missing required scopes. Got: ['read:compliance_user_data'] Needed one of: ['read:compliance_activities', 'read:org_audit']
```

The list after `Got:` names the scopes (permissions) that the key holds, here only `read:compliance_user_data`. The list after `Needed one of:` names the scopes that this read endpoint accepts. No value appears in both lists, which explains the refusal, and you can see that without opening either admin interface. In code, match on the 403 status and the type `permission_error`, since message wording might change over time.